An engineer rewriting a payroll calculator has one question: does the new version behave like the old one, including with records saved years ago?

Three conditions in Anthropic's article "How to prepare for AI-driven code modernization projects" address this. They can go into the certificate, the conditions that every modernization change must meet. The first is that current and target versions produce the same output from the same input, and that input can be live, recorded, or Claude-generated. The second is that persisted state and wire formats round-trip between current and target versions, which covers her stored records. The third is that changes run in staging for an agreed period with no regressions in error rates, latency, or alerts. As with the rest of the certificate, which conditions she includes depends on the target she has defined.